**The `--tools` flag and Code Mode background code**

Passing tool names to the `--tools` flag when you start Claude Code can keep Claude waiting for Code Mode code rather than letting it run in the background. Code Mode is an experimental feature in which Claude writes JavaScript that makes tool calls, and waiting means that Claude answers only after that code ends. The remedy is a new session started in auto mode, with Code Mode on and with `--tools` left off the command.